This `agent_toolset_20260401` entry, placed in the `tools` array of a Claude Managed Agents agent, enables the built-in tools under the `auto` policy, so the server evaluates each call and runs, denies or pauses it. The two `configs` overrides disable `web_fetch` and `web_search`. Both must be listed explicitly, because a bare toolset enables all eight tools.

```json
{
  "tools": [
    {
      "type": "agent_toolset_20260401",
      "default_config": { "enabled": true, "permission_policy": { "type": "auto" } },
      "configs": [
        { "name": "web_fetch", "enabled": false },
        { "name": "web_search", "enabled": false }
      ]
    }
  ]
}
```